# Decision guide: cloud session, project or Remote Control

The Claude app for iOS and Android offers three ways to work with Claude Code from a phone. Three questions sort them out.

**Will your computer be off?** If so, pick a cloud session or a project. Remote Control works only while your machine is on and running Claude Code or the Desktop app.

**Does the work depend on your own machine?** Tasks that need your local filesystem, local tools or MCP servers call for Remote Control. It links the app to a Claude Code session running on your computer. Code execution and file access stay on that computer, and the phone drives the session.

**Is it one task or a stream of work?** A cloud session runs on cloud infrastructure, which Anthropic manages by default. It fits when the repository lives on GitHub and the task should continue after you put the phone away. A project is a conversation in which Claude coordinates parallel threads of work and reports back to you. It fits a stream of related work, where you want to see which threads have finished and which are waiting for you.

| Situation | Choice |
| :- | :- |
| Fix a bug in a GitHub repository while your laptop is shut down | Cloud session |
| Follow several related pieces of work and see which need input | Project |
| Continue work that calls an MCP server on your workstation | Remote Control, with the workstation on |